Which knitting patterns does the catalog page look up most often, and which ones were removed last spring? A yarn shop's developer hopes the logs on Anthropic's side can answer both questions for her pattern assistant, which stores PDFs with the Files API.

The Compliance API's Activity Feed cannot answer the first question at all. It records uploads, content downloads and deletions from the Claude Console, a CLI sign-in or a Developer API key, but it never records listing files or retrieving file metadata.

The second question depends on timing. Operations that occur while the Compliance API is off are not recorded, and those records cannot be recovered later. Her organization turned it on in summer, so the spring deletions are absent for good. Anyone planning to rely on this trail needs the Compliance API on beforehand.